**One app, two jobs: quick ticket tagging and tricky code review, both on Claude Sonnet 5. Can they think at different depths?**

Yes, through the `effort` parameter. Claude Sonnet 5 uses adaptive thinking, which is on by default and means the model itself decides how much to think. You steer that depth with `effort`, and you can choose a level for each workload, so tagging and code review don't have to share a setting. If you leave it unset, Claude Sonnet 5 runs at `high`, the default on both the Claude API and Claude Code. In your case, both jobs would get `high` until you pick something else for one of them.